The Code with Claude session on teaching agents to learn from your team, listed on claude.com, describes an agent that improves itself daily. The method is to treat the agent's instructions as code. Changes to those instructions are edited, reviewed and merged like any pull request (PR), the standard unit in which a proposed code change is checked before it is accepted.